# Where Claude Code lives and how a shell finds it

A shell locates a command by searching the directories listed in PATH. The Claude Code installer writes its program to `~/.local/bin/claude` on macOS and Linux and to `%USERPROFILE%\.local\bin\claude.exe` on Windows. When an installation succeeds and `claude` still produces `command not found` or `not recognized`, the install directory is absent from PATH.

The age of the install is one explanation. Installers before v2.1.361 left PATH unchanged, and updating Claude Code does not change PATH either. Running the install command again lets the installer add the directory, except in the setups where you have to add Claude Code to PATH yourself. Anyone who wants to remain on a particular channel or version should rerun the command that installs that channel or version.

The VS Code extension is a different case, because it never puts a file at that location. It carries a private copy of the CLI inside the extension directory, uses that copy for its own chat panel, and does not add it to PATH. With only the extension installed, `~/.local/bin/claude` does not exist, and terminal use requires the standalone install.

A manual PATH edit must go in a file that the shell actually reads. Terminal on macOS starts Bash as a login shell, which ignores `~/.bashrc`. It reads only the first of `~/.bash_profile`, `~/.bash_login` or `~/.profile` that exists. The PATH line therefore belongs in `~/.bash_profile`, with one exception: if that file is missing and `~/.bash_login` or `~/.profile` is already present, add the line to the existing file and do not create `~/.bash_profile`.